**Briefing: what goes at the top of a Common Room weekly prep brief**

The weekly-prep-brief skill belongs to the partner-built Common Room plugin in Anthropic's knowledge-work-plugins repository. Its briefing guide lists "Week Overview Priorities", the situations that Claude is told to flag prominently at the top of the brief it writes for a rep. They can be read in three groups.

**Deadlines, risk and support.** Claude flags a trial that expires within 7 days, a renewal due within 30 days, and any churn risk signals that have been detected. Open critical support tickets and unresolved escalations are flagged as well.

**Growth, people and competition.** Expansion signals worth raising in the call belong at the top. So does a meeting that an executive stakeholder or a new champion is attending. The guide also lists a champion who recently changed jobs and competitive signals in the account.

**Openers.** Recent company funding, a product milestone or strong community advocacy is flagged too, and the guide says to use such an item as an opener.

**Two renewal windows.** The guide uses two different renewal figures for two purposes. The 30-day figure decides whether a renewal is flagged at the top of the brief. A 90-day figure decides research depth: a renewal within 90 days calls for full research with emphasis on risk and health signals. A renewal 60 days away therefore receives full research without meeting the 30-day threshold, while one 20 days away meets both. An active opportunity, meaning an open deal, also receives full research, with the emphasis on deal signals instead.